**There seem to be two ways to apply for Enterprise Frontier Safeguards. Nobody sent us anything, and we just want to apply. Which one is ours?**

Use the regular "Apply for Enterprise Frontier Safeguards" process, which is the one for companies that no vendor has asked to apply.

The other route, applying from a vendor's link, fits a narrower case. Your company uses Claude inside a software vendor's product, for example a coding assistant or a customer support tool, and that vendor asked you to apply to Anthropic for zero data retention or Enterprise Frontier Safeguards (EFS, in beta). The application then concerns the requests you send through that vendor's product. Without such a request from a vendor, the link route isn't meant for you.